**Claude Desktop's built-in SSH client and `~/.ssh/config`**

The built-in SSH client is one of the two clients that Claude Desktop can use to reach the host of an SSH remote session. The other is the device's OpenSSH client. When the built-in client makes the connection, these parts of the host's entry in the user's `~/.ssh/config` apply:

- hostname
- port
- user
- identity file
- SSH agent
- `ProxyCommand`

`ProxyJump` isn't among them, because it works only with the OpenSSH client.